**`prompts/list` and `prompts/get`**

`prompts/list` and `prompts/get` are two Model Context Protocol (MCP) methods for working with prompts, the reusable templates that a server offers. `prompts/list` is for discovery: its response is an array of prompt definitions, and each definition includes the arguments that the prompt accepts. `prompts/get` is for retrieval of one prompt, and what it returns is an array of prompt messages.